**`BetaComputerToolUseBlock` (Claude beta Messages API)**

`BetaComputerToolUseBlock` is a union type in the Claude beta Messages API. It groups 17 tool use block types, each tied to a single action of the computer toolset. A tool use block is the object that records one tool call. The union's members include the blocks for `key`, `hold_key`, `type`, `cursor_position`, `mouse_move`, `left_mouse_down`, `left_mouse_up`, `left_click`, `left_click_drag`, `right_click`, `middle_click`, `double_click` and `triple_click`. The definition names three members outright and counts the other fourteen:

```
BetaComputerToolUseBlock = BetaComputerKeyToolUseBlock or BetaComputerHoldKeyToolUseBlock or BetaComputerTypeToolUseBlock or 14 more
```